The university hackathon is over, and Jonas, the teaching assistant who organized it, has thirty team areas left in the department's Anthropic organization. He wants to retire them in a loop and searches his editor's autocomplete for a way to delete one, without success.

Retiring a workspace in the Anthropic Python SDK is done by archiving it. `client.organization.workspaces.archive(workspace_id)` sends POST /v1/organizations/workspaces/{workspace_id}/archive and returns the `Workspace`. Jonas found nothing under "delete" because the `client.organization.workspaces` resource has no `delete` method. Its methods are `create`, `retrieve`, `update`, `list` and `archive`. The request is a POST to an `/archive` sub-path and does not use the DELETE verb.

```python
# client is the SDK client; hackathon_ids is his own list of workspace IDs
for workspace_id in hackathon_ids:
    workspace = client.organization.workspaces.archive(workspace_id)
```